**Who hosts the browser?**

Sketching the architecture for a used-book sourcing tool, a developer draws one box for her server and one for the Claude API. Claude Opus 5.5 is meant to open secondhand sellers' sites and compare editions, and she expects Anthropic's side to load those pages.

Her diagram lacks a box. The browser use tool (`browser_toolset_20260801`) is client-side: Claude requests actions such as `navigate` or `screenshot`, and her application carries them out with its own browser automation, then returns the results. Anthropic does not run the browser actions, and it does not retain page content beyond standard API handling. The session, downloads and uploaded files remain in her environment.

She needs to operate a browser herself. If the task were only reading pages she can point Claude to, the web fetch tool, which the API runs, would need none.